**Sarcasm as a corner case in tweet classification**

Sarcasm is a corner case, meaning a tricky input at the edge of a task, when Claude is asked to classify tweets as positive or negative. The tweet "Yeah, sure, that was the best movie I've seen since 'Plan 9 from Outer Space'" looks positive on the surface. Its correct label is negative, since that film is famously terrible. Adding examples to the prompt, each a sample input with its ideal output, shows Claude exactly how to respond.